**`cma-filesync` at upgrade time**

`cma-filesync`, the image that handles file copying for the preview Files API on self-hosted Claude Managed Agents on Kubernetes, has to be built again at each upgrade, from the new release's archive. With copying on, sandbox pods can't start without it. Run the build in the new archive's top directory, with the variables set as for the other images:

```bash
docker buildx build --platform "$PLATFORM" -f kubernetes/filesync/Dockerfile -t "$REGISTRY/cma-filesync:$TAG" --push .
```